To serve as test fixtures, Anthropic's On-Call Kit repository (anthropics/oncall-kit) keeps invented incident threads under `test-fixtures/corpus/threads/`. One follows an on-call responder through a `ci-flaky-test` alert from start to finish. Scoping compares six hours of failures against the previous day with this query:

```
sum(ci.test.failures) by (pipeline)
```

After a timeline check of releases and merges to ci/ paths and a read of one failure log, the responder blames resource contention on spot runners, temporarily skips the flaky test with an expiry, hands it to its owner, and closes the incident once metrics return to baseline. That made-up thread, labeled "FICTIONAL — test fixture", is INC-2003.md.